**Q: Claude Code shows me a survey about session quality now and then. Is the frequency fixed?**

It isn't fixed. The `feedbackSurveyRate` setting changes how often the session quality survey appears in Claude Code. You don't need an administrator to adjust it, since its scope is `Any file`: it can go in your user file `~/.claude/settings.json`, a project's `.claude/settings.json`, or `.claude/settings.local.json`. An organization can also include `feedbackSurveyRate` in the managed settings it deploys, which is the fourth location that the `Any file` scope covers.